**Allow and deny rules on a symlinked path in Claude Code**

Allow rules and deny rules in Claude Code treat a symlinked path differently. An allow rule applies only when the requested path and the file it resolves to both match, so reading through a link in an allowed directory that points outside it isn't covered. A deny rule applies when either one matches.

```text
Allowed:  Read(./project/**)
Denied:   Read(~/.ssh/**)
Symlink:  ./project/key -> ~/.ssh/id_rsa
```

Reading `./project/key` is blocked here, since its target fails the allow rule and matches the deny rule.